A fleet-maintenance dashboard has two callers of Claude: a backend service that already has an AWS IAM identity, and a small script that a developer would rather configure with a single key. An Amazon Bedrock API key from an earlier project is at hand, and she wonders whether it is the right credential.

The dashboard uses Claude Platform on AWS, the Anthropic-operated service reached through an AWS account. It has two authentication methods: AWS IAM with SigV4 (AWS request signing), or a Claude Platform on AWS API key. Amazon Bedrock, on both `bedrock-mantle` and `bedrock-runtime`, authenticates with AWS IAM (SigV4) or an Amazon Bedrock API key.

SigV4 appears in both offerings, but each names its own kind of key. The backend can sign requests with IAM, and the script should use a Claude Platform on AWS API key.